`program_error` can be the downstream effect of a `session.error` in Claude Managed Agents (beta), but only under two conditions. A `session.error` lands on the failing thread's stream when something the session depends on fails, such as the model, an MCP server, credentials or billing. A workflow run, the execution of an agent-written program, doesn't end from that event alone. It ends with `program_error` if the failure makes one of its threads fail and the workflow lets that end the run.